Running twice must be harmless for a Claude Managed Agents custom tool, the kind your application executes, because a tool that was in progress when the process died gets run again. Finishing promptly matters as well, since 325 seconds is the allowance per call; in Go, `ToolTimeout` sets a different value. Both behaviors belong to the SDK session tool runner, which Python, TypeScript and Go provide for executing custom tool calls.